Certificate requirements, in the context of MCP tunnels for Claude Enterprise, are the rules that an organization's certificates have to meet. They address two things: the organization's CA (certificate authority) and the server certificate. They are a separate topic from setup repairs, which cover revoking a CA that isn't used, and from limits and credentials, which cover credential lifetimes and maximums.